**Q: I've written plenty of Win32 code, so my main thread already runs a GetMessage loop. Joining the Zoom Video SDK session from a worker thread should be fine then, correct?**

It won't work. The Zoom plugin for Claude explains that Zoom Video SDK callbacks on Windows are tied to the thread that called `joinSession()`, so a message loop on the main thread doesn't deliver callbacks that belong to a worker. This arrangement is marked as wrong:

```cpp
void WorkerThread() {
    sdk->joinSession(context);  // Callbacks tied to this thread
}

int main() {
    std::thread worker(WorkerThread);

    MSG msg;
    while (GetMessage(&msg, NULL, 0, 0)) {
        TranslateMessage(&msg);
        DispatchMessage(&msg);
    }
}
```

The fix is to run the message loop on the same thread that calls the SDK methods.